**Q: Do the per-token rates change if I move from Claude Opus 4.5 to Opus 4.8 or Opus 5?**

The rates stay the same. On the Claude API, Claude Opus 5, Opus 4.8, Opus 4.7, Opus 4.6 and Opus 4.5 are all priced alike per million tokens (MTok): $5 for base input, $6.25 for writes to the 5-minute prompt cache, $10 for writes to the 1-hour prompt cache, $0.50 for cache hits and refreshes, and $25 for output.

Token counts can still change. Claude 4.7 and later models use a newer tokenizer that produces approximately 30% more tokens for the same text, with the exact increase depending on content and workload shape. The same prompt can therefore cost more on Opus 4.8 than on Opus 4.5.